**Navigation actions for the band above the prompt**

These Claude Code keybinding actions operate the band above the prompt, where mods draw buttons, input fields and selects:

| Action | Default | Effect |
| :- | :- | :- |
| `abovePrompt:next` | Tab | Focus the next control |
| `abovePrompt:previous` | Shift+Tab | Focus the previous control |
| `abovePrompt:press` | Enter | Press the focused button, submit the focused input field, or pick the highlighted option in a select |
| `abovePrompt:leave` | Escape | Return focus to the prompt |
| `abovePrompt:highlightNext` | Down | Highlight the next option in a focused select |
| `abovePrompt:highlightPrevious` | Up | Highlight the previous option in a focused select |